**Q: Braintrust's AI screening: how much money and time saved?**

Anthropic's case study of Braintrust, a recruiting platform that uses Claude, reports savings of over $150K as of its writing. Those savings came from talent screens that were 100% AI-powered. On time, the case study says the screens gave results in minutes rather than weeks, and that they uncapped throughput. It separately lists, among Braintrust's results with Claude, that AI-assisted screening and interviews save recruiters significant time. The $150K figure is a "to date" total, so it describes savings up to the point when the case study was written.